**I'm curious who was behind the AI push at Armanino. Was it an outside vendor, or someone inside the firm?**

It came from inside. According to Anthropic's case study on the accounting firm, AJ Yawn, Partner in Charge for Product and Innovation at Armanino, spearheaded the initiative. He stated the goal this way: "We want to lead the industry on adopting AI for critical accounting workflows." His team of software engineers was building a platform meant to put AI capabilities at the fingertips of everyone at Armanino, from auditors to consultants. The effort set out to change services that had traditionally been highly manual in the industry and often left clients with limited visibility into the process.